The dcf-model skill in Anthropic's financial-services repository tells Claude to recalculate a discounted cash flow (DCF) workbook's formulas before delivering it:

```
python recalc.py model.xlsx 30
```

Claude then reads the `status` field of the output. A value of `"success"` means there are zero formula errors. If the value is `"errors_found"`, Claude checks `error_summary`, reads TROUBLESHOOTING.md for debugging guidance, fixes the errors, and runs the script again until `status` is `"success"`.